Having cloned the code of an AI security reviewer and changed a few lines in its filtering logic, an open source contributor named Oyelaran wants to confirm that nothing broke before he shares the patch.

The project is anthropics/claude-code-security-review, home of the Claude Code Security Reviewer GitHub Action, and it includes a test suite for validating functionality. He enters the repository's directory and runs `pytest` on the `claudecode` folder:

```bash
cd claude-code-security-review
# Run all tests
pytest claudecode -v
```

The command `pytest claudecode -v` runs all the tests. It targets `claudecode` because that directory holds the test suites, in files named `test_*.py`, alongside the code itself. The file Oyelaran edited, `findings_filter.py`, which contains the false positive filtering logic, is in the same directory, as is the main audit script, `github_action_audit.py`.